A team building a recipe-substitution assistant on the Claude API has reviewed its eval carefully. The test cases are valid, the harness records errors properly, cost and latency are measured correctly, and the grader agrees with human labels. They are about to pay for several rounds of prompt changes.

One check remains: whether the eval has the resolution to see the effect they want. An eval can pass on task design, harness, metrics and grader and still be useless for the decision, because run-to-run noise hides the improvement.

The team should check detection power twice: before the first full pass, and again before round 1 of a hillclimb (repeated rounds of changing the prompt and re-scoring). The check compares the noise floor with the headroom and with the smallest gain worth shipping. Finding the shortfall after several paid rounds is the expensive route.